At the bottom of a membership response, Yuki finds a long string of letters and digits and wonders whether to discard it. She is a data analyst at a Claude Enterprise organization who is collecting everyone in a large access group.

```json
"next_page": "eyJjdXJzb3IiOiAicmJhY19ncm91cF8wMSJ9"
```

That string is the pagination token of the List RBAC Group Members endpoint in the Claude API. The `next_page` field is either a string token or null. To retrieve the next page of data, Yuki supplies the token as the `page` query parameter of her subsequent request:

```
GET /v1/organizations/rbac_groups/{rbac_group_id}/members?page=eyJjdXJzb3IiOiAicmJhY19ncm91cF8wMSJ9
```

Her code has to handle null, since there is then no token to send, and the companion boolean `has_more` reports whether more results remain. The RBAC Groups API is not available outside Claude Enterprise organizations.